**Checking that the gateway loaded the right certificate**

Two checks verify certificate client authentication on a Claude apps gateway (Claude Code v2.1.284 or later on the server). A single developer's sign-in through the gateway proves that the identity provider accepts the certificate. Before that, match the SHA-1 thumbprint that the provider displays for the uploaded certificate against the one the gateway reports after a restart. The gateway prints that thumbprint, along with the subject and expiry date, in the boot log line containing `oidc: client authentication private_key_jwt`.